**What `updated_at` misses**

`updated_at` on a Claude Platform user profile is not a dependable signal of Enterprise Frontier Safeguards (EFS) changes. Java and PHP spell the field `updatedAt`; C# and Go spell it `UpdatedAt`. When a customer's EFS status changes, the field may or may not move with it. An unchanged value leaves open whether `programs.efs`, the field holding the EFS status, is different from the last time it was read.